Slicing software at a 3D printing bureau shows a splash screen for a good while before its buttons respond. To cope, the developer put a long fixed sleep after every single action, and simple jobs now crawl.

The pause can be requested only where it is needed. Claude's `computer_toolset_20260801` computer use toolset, available with Claude Opus 5.5 on the Claude API, includes a `wait` member that pauses before the next action, for example while an application loads. Its one input is `duration`, given in seconds, with a maximum of 300.

```json
{
  "type": "tool_use",
  "id": "toolu_...",
  "name": "wait",
  "toolset_name": "computer",
  "input": { "duration": 20 }
}
```

The application runs every toolset call in its own environment, so the executor sleeps for 20 seconds here and then returns a `tool_result`. Like the other members, `wait` is enabled by default, and the blanket sleep can be removed.